**Clearing a Claude Code session from the list while keeping its transcript**

You can take a background session off Claude Code's list and still return to the conversation later with `claude --resume`, since the transcript remains on your local machine. What goes away is the list entry and, when deleting it is safe, a worktree that Claude created for that session. Be aware that the worktree can also cause Claude Code to refuse the deletion. The command for this cleanup is `claude rm <id>`, using the session's short ID.